A catering company wants the menus and cost sheets that Claude produced in staff chats copied into a shared library. The developer's first attempt passes the conversation's identifier where the file's belongs and gets this back:

```text
Invalid claude_gen_file_id format: 'claude_chat_01H5CWunD7RpVJ5bHa8RCkja'
```

That is a 400 `invalid_request_error` from Claude's Compliance API, and the echoed value shows the mistake: a `claude_chat_...` ID is not a form the generated-file endpoints accept.

The right IDs sit in the `generated_files` array of each chat message. For content or metadata, send them to the endpoints under `/v1/compliance/apps/chats/generated-files/*`. Two ID forms appear in that array, `claude_gen_file_...` and `claude_file_...`, and these endpoints accept both, so the library job needs no sorting by prefix for anything taken from `generated_files`.